**Q: When I interrupt a running agent from TypeScript, can I learn which of my messages were still waiting at that moment?**

Yes, provided the Claude Code CLI advertises the `interrupt_receipt_v1` capability. In the TypeScript Agent SDK, the init message (`SDKSystemMessage`) carries a `capabilities` array listing the protocol behaviors the CLI implements. When `interrupt_receipt_v1` is in it, `interrupt()` resolves with an `SDKControlInterruptResponse`, a receipt that lists the messages pending when the interrupt arrived.

```typescript
if (message.type === "system" && message.subtype === "init") {
  const getsReceipt =
    message.capabilities?.includes("interrupt_receipt_v1") ?? false;
}
```

Check for that value before depending on the receipt. The `capabilities` field itself requires Claude Code v2.1.205 or later and is missing on older CLIs.